**Spell checking in the Claude Code prompt input**

Spell checking is a Claude Code feature that underlines misspelled words in the prompt input while you type. It is off by default. Its scope is the input box alone: Claude's replies and your files are never checked. Checking also doesn't run while the input box is in shell mode, in `Ctrl+R` history search, or in voice dictation, and Claude Code checks nothing at all in screen reader mode.